# FAQ: prompt caching and the Claude API bill

**Which response fields tell me what I paid for?**
Every Claude API response carries a `usage` object, and three of its fields divide the prompt by price. `input_tokens` holds the tokens processed at full price, outside the cache. `cache_creation_input_tokens` holds the tokens this request stored in the cache, charged at a write premium of about 1.25×. `cache_read_input_tokens` holds the tokens this request took from the cache, charged at a reduced rate that differs by model.

**My agent has been running all afternoon, yet `input_tokens` says 4K. Did it lose its history?**
No. That field counts only what was left over after caching, and the remainder of the prompt was served from cache. To get the real prompt size, add all three fields: `input_tokens + cache_creation_input_tokens + cache_read_input_tokens`.

**Do I pay the write premium on the whole conversation each turn?**
Not when caching works. A write is billed only for the delta beyond the highest cache hit, meaning the furthest point in the prompt that matched a stored entry. In a steady multi-turn loop, a request reads everything accumulated so far and writes only what the latest turn added.

**Will the API return an error if caching stops working?**
It will not, and this is why the silent failure is the most expensive one in production. Requests go on succeeding, nothing announces the problem, and the bill is simply higher.

**Then what counts as proof that caching works?**
Only the `usage` fields. A successful response or a `cache_control` marker in the request does not show that any tokens were read from cache.